A nonprofit coordinator finished a fundraising deck in Claude Slides, the deck feature inside Claude conversations, and her board treasurer says he can't open it. Nothing is broken: other people can't open a Claude Slides deck until its creator shares it.

She uses Share to choose who can open the deck and what they can do, which is view, comment or edit. The treasurer only needs to give feedback, so comment access suits him, while her co-author gets edit access. Everyone she invites needs a Claude account. There is one more condition if she is on a Team or Enterprise plan: an owner of her organization decides whether she can share outside it. If the treasurer isn't part of the organization in Claude, sharing with him depends on that owner's decision.